`client.beta.sessions.events.send` and `initial_events` are the two routes for starting an outcome, a rubric-graded target result, in Claude Managed Agents (beta). With the first, shown by its Python SDK name, you create the session and afterward send a `user.define_outcome` event to it. With the second, you place a single `user.define_outcome` event in the session create request, which creates the session and starts the work in one call. The field is spelled `initialEvents` in Java and PHP and `InitialEvents` in C# and Go.